# Where Claude Managed Agents cloud sandboxes are available

In Claude Managed Agents, an environment is the sandbox configuration in which an agent runs. An environment with `type: cloud` gives each session its own isolated sandbox, a fresh Linux container. These cloud sandboxes are in beta on every model. Picking a different model for the agent therefore doesn't move the feature out of beta, because the status belongs to the feature as a whole.

The Managed Agents API, which includes cloud environments, can be reached through three platforms, and it has the same status on each:

| Platform | Status |
| --- | --- |
| Claude API | Beta |
| Claude Platform on AWS | Beta |
| Claude Models on Google Cloud (Anthropic managed) | Beta |

Beta status has a practical consequence for requests. Claude Platform uses beta headers to open up experimental features and new model capabilities before they become part of the standard API. Managed Agents is one of those features, and the header value that it requires is `managed-agents-2026-04-01`.

The same status shows up in the shape of the Python SDK, where the environment and session calls sit under `client.beta`. This call creates a cloud environment:

```python
environment = client.beta.environments.create(
    name="python-dev",
    config={
        "type": "cloud",
        "networking": {"type": "limited", "allow_package_managers": True},
    },
)
```

A developer who is planning around cloud sandboxes has three things to confirm: that the platform in use is one of the three in the table, that beta status is acceptable for the project, and that the integration uses `managed-agents-2026-04-01`.